A person who wants Claude connected to AI-driven software for financial planning and analysis (FP&A) and performance management can find such a connection in the Claude marketplace. One product listed there calls itself, through its listing, "the most adaptable AI-driven FP&A and performance management software." The product making that claim is Jedox, and its marketplace plugin is what links Claude to it.